**Installing Claude for Healthcare**

Claude for Healthcare, Anthropic's experimental plugin for healthcare work, is installed with two slash commands run in order:

```
/plugin marketplace add anthropics/healthcare
/plugin install healthcare@healthcare
```

The first command adds the anthropics/healthcare GitHub repository as a plugin marketplace. The second installs the plugin itself, identified as `healthcare@healthcare`. One installation covers the whole bundle, since its skills load only when they are relevant.